`sandbox.ignoreViolations` is a Claude Code setting that silences violation reports from the sandbox, the feature that isolates Bash commands from your filesystem and network on macOS, Linux and WSL2. It is meant for paths that a command is expected to probe. The key can go in any settings file: `~/.claude/settings.json`, `.claude/settings.json`, `.claude/settings.local.json`, or managed settings.